**Which Claude plugin provides `integrate_with_gocardless` and `read_gocardless_resource`**

Two tools make up the full tool list of a Claude marketplace plugin meant for developers working on GoCardless payment API integrations:

```
integrate_with_gocardless
read_gocardless_resource
```

Someone who comes across either `read_gocardless_resource` or `integrate_with_gocardless` in Claude can trace it to the same listing on claude.com. Both belong to the plugin named GoCardless.